No change goes through until the user approves it, according to the Claude marketplace listing for one Google Analytics plugin. The changes in question cover key events, custom dimensions, audiences and property settings in Google Analytics 4 (GA4), all of which the plugin is described as managing. The plugin making this promise is Google Analytics by Markifact, from the developer Markifact.